At a company selling shift-scheduling software for bakeries, the marketing lead manages the connector's listing on claude.ai from one Claude account, while an engineer administers the Claude Console organization from another. They want bakers to create accounts while adding the connector in Claude.

Sign-up from a connector, part of the signing in with Claude beta, sets requirements on roles. Setting it up takes the Admin role in a Claude Console organization, which the engineer holds. Testing and review demand more: a Console Admin who also manages the listing on claude.ai, using the same Claude account for both. With the duties split across two accounts, the company doesn't satisfy that yet, so one Console Admin's account needs to manage the listing as well. The company also needs a homepage on a domain whose control it can prove.